Capturing conversations as they occur does not require blocking any of them. A Claude Enterprise organization can point Anthropic at an HTTPS endpoint that approves whatever arrives, whatever the transcript contains, and then stores the delivered frame (the request payload). The verdict body is fixed as `{"action": "allow"}`, so the server has no scanning rules to evaluate. This design is the always-allow server, an archiving use of Inference hooks.